**Q: New Owner on a Claude Team plan here. How do I tell members whom to email when they need access or a seat?**

Set an internal help contact, the person or team members reach about access, seats, and features your organization manages. Primary Owners and Owners on Team and Enterprise plans can do it:

1. Find the Internal help contact section.
2. Enter an address in Email.
3. If you want, enter the name of the person or team in Name (optional), up to 100 characters.
4. Click "Save changes."

The contact has to be an email address, not a link, with no accented or non-Latin characters. No confirmation email is sent, so check the address before saving. Members then see the contact in Settings > Account.